Hannah runs agents for a market research agency from a Ruby service. Her wish list has four items: cap what a single session may use, fix where inference runs, have skills load automatically from the team's GitHub repository, and give the model an advisor to consult. She wonders how many upgrades that takes.

One upgrade covers the list. Version 1.61.0 of the Anthropic Ruby SDK, released on 2026-08-07, added support for session budgets, the advisor tool, pinned inference location and skills auto-loading from GitHub. Moving her dependency to 1.61.0 or later gives her all four.

The advisor tool has a longer history in the SDK. It first appeared as a beta in version 1.32.0 (2026-04-09), which explains why Hannah may find it in an older installation that lacks the other three features.